**Q: We have one product on the Messages API and another on Managed Agents. Will a single fallback config cover refusals in both?**

It will cover only the first. Claude's client-side fallback, the beta SDK middleware that retries a refused request on the models in your list, is available on the Messages API alone. For your Messages API product, add the middleware to the SDK client and call the beta Messages methods, and refused requests get retried on your fallback models. Managed Agents isn't supported by this feature, so nothing you set in the middleware retries a refused turn there. That product needs its own handling for the refused turn, separate from the client-side fallback configuration.